**A colleague published a plugin named `deploy-helper` in their own marketplace and told me to "just install it". I'm new to Claude Code. What do I type?**

You run two commands in your shell. The first registers your colleague's marketplace, the catalog that lists the plugin, and you need it only once. The second installs the plugin:

```bash
claude plugin marketplace add your-org/your-marketplace
claude plugin install deploy-helper@your-marketplace
```

Replace the placeholders with the values that your colleague gives you. The argument to `marketplace add` can take three forms: a GitHub `owner/repo` shorthand as shown above, a URL, or a path. In the install command, the part before the `@` is the plugin's name and the part after it is the marketplace's name.